**Code review: a shell script that resolves spend limit increase requests**

The script under review calls the Claude Enterprise Admin API (public beta) to approve or deny members' requests for a higher spend limit, which caps usage credit spending. Its approve step sends this body:

```json
{"amount": "750.50", "period": "weekly"}
```

**Comment 1.** The approve endpoint will return 400 for this `amount`. Fractional values are rejected, as are negative values and anything that is not a valid decimal string. The field takes a whole number of minor units written as a string.

**Comment 2.** Any `period` other than `"monthly"` fails with 400 and "period: not yet supported". Drop the field, since `"monthly"` is the default. The author also wanted no email sent to the member, so the corrected call is:

```bash
curl -X POST "https://api.anthropic.com/v1/organizations/spend_limit_increase_requests/slir_01AbCdEfGhIjKlMnOpQrSt/approve" \
-H "x-api-key: $ANTHROPIC_ADMIN_KEY" \
-H "content-type: application/json" \
-d '{"amount": "75000", "suppress_notification": true}'
```

**Comment 3.** The deny branch is correct as written and likewise skips the email:

```bash
curl -X POST "https://api.anthropic.com/v1/organizations/spend_limit_increase_requests/slir_01AbCdEfGhIjKlMnOpQrSt/deny" \
-H "x-api-key: $ANTHROPIC_ADMIN_KEY" \
-H "content-type: application/json" \
-d '{"suppress_notification": true}'
```

**Comment 4.** The script currently logs every 400 as bad input and continues. Two 400 messages describe the organization instead, on approve and deny alike. "this endpoint is not supported for this organization type" means the organization is not on an Enterprise plan, and "overage billing is not enabled for this organization" means usage credits are not enabled. Editing the request body fixes neither, so the script should stop and print the message.